**Incident review: the chat widget that hung, then stopped streaming**

*System:* a PHP chat endpoint that relays replies from the Claude API through the PHP SDK's `createStream()` method.

**What happened.** Workers occasionally stayed busy long past the limit the team believed it had configured. Three fixes shipped before the behavior was right.

**First finding.** The original code passed `'timeout'` in `requestOptions:`. The PHP SDK doesn't enforce that option, so nothing had been limiting the calls. An effective timeout is set in seconds on the HTTP client, as in `new Client(requestOptions: ['transporter' => new GuzzleClient(['timeout' => 5.0]), 'maxRetries' => 2])`, where `GuzzleClient` is an alias for `GuzzleHttp\Client`.

**Second finding.** Fix one added a `'transporter'` to the `createStream()` call itself. It did nothing, because `'transporter'` is ignored there. A per-request timeout for a stream uses the `'streamingTransporter'` key.

**Third finding.** Fix two switched keys but omitted `'stream' => true` from the Guzzle options. Users then saw no text until the entire response had arrived, and the timeout applied to the whole stream.

**Fourth finding.** With `'stream' => true` in place, text flowed again, but the timeout on `createStream()` limits only the wait for the response to begin. A connection that went quiet halfway through was still unbounded. Fix three added `'read_timeout'` to the Guzzle client.

**Final code.**

```php
use GuzzleHttp\Client as GuzzleClient;

$stream = $client->messages->createStream(
    model: 'claude-opus-5-6',
    maxTokens: 1024,
    messages: [['role' => 'user', 'content' => $question]],
    requestOptions: [
        'streamingTransporter' => new GuzzleClient([
            'timeout' => 5.0,
            'stream' => true,
            'read_timeout' => 10.0,
        ]),
    ],
);
```

**Follow-up.** A mid-stream stall now surfaces as an error from the HTTP client instead of an SDK exception, so the endpoint's error handling has to cover Guzzle's error too.